A DevOps engineer plans to run a nightly review agent on a machine that is wiped after each job, under his own admin account. The Claude Cookbook's scheduled repository reviewer (Python Claude Agent SDK) calls for a different setup on both counts.

Its script, `scheduled_review.py`, should run on a persistent host, because resuming the previous review depends on two local files surviving between cycles. One is `.last_review_session`, the session file the script keeps beside itself in its service directory. The other is the session transcript the SDK writes under `~/.claude/projects/`, or under the `projects/` directory in `CLAUDE_CONFIG_DIR` when that variable is set.

The job should also have a user whose file access is limited to what the review needs. He should run every setup step, such as creating the service directory and the environment file, as that same user.